**Worked example: magnifying the top band of a chart for Claude**

This example traces the numbers in the Claude Cookbook zoom-tool notebook (published November 22, 2025), which is written in Python with the Anthropic SDK.

**The image.** The chart is 1325x777 pixels. The helper `prepare_image()`, which resizes an image to the size Claude will see, leaves it at 1325x777.

**What Claude is told.** The user message labels the image before showing it:

```python
content.append({"type": "text", "text": f"Image {i} ({view.width}x{view.height} pixels):"})
```

For this chart the label reads `Image 0 (1325x777 pixels):`. The question text then states, "Coordinates are absolute pixels with the origin at the top-left corner." The dimensions and the convention together fix the pixel space for any zoom request.

**What Claude can call.** The tool's signature is:

```python
def zoom(x1: int, y1: int, x2: int, y2: int, image_index: int = 0) -> list:
```

Its four coordinates are absolute pixels in the image as Claude sees it. The right edge `x2` has to exceed `x1`, and the bottom edge `y2` has to exceed `y1`. The docstring presents zoom as the tool for text, numbers, lines or details that are too small to read with confidence in the full view. It explains that the region is taken from the full-resolution original and scaled up to fill the image budget, and that a further zoom gives still finer detail.

**The manual test.** The notebook called the underlying crop-and-magnify helper directly on the upper 30%:

```python
result = handle_zoom(chart_image, view.size, x1=0, y1=0, x2=view.width, y2=int(view.height * 0.3))
```

With a height of 777, `y2` is 233, so the rectangle runs from (0,0) to (1325,233). The crop was 1325x233 px of the original, and it was returned at 2576x453 px.